**Is `status: "failed"` looser than `is_error: true`? I'd like my failed render job to return just the broken image.**

It's no looser. In a Claude API `tool_result` block, `status: "failed"` means that the call ended with an error, exactly as `is_error: true` does, and both put the same two requirements on `content`: it must be text, and it can't be empty. An image doesn't meet the first requirement, so describe the failure in words:

```json
{
  "type": "tool_result",
  "tool_use_id": "toolu_01",
  "content": "Render failed at frame 88: missing texture.",
  "status": "failed"
}
```

If your job can fail without a message, supply a fallback sentence so that `content` is never blank. Use only one of the two fields, since a block can't have both `status` and `is_error`.